**Troubleshooting: requests don't reach the proxy of a Claude Enterprise MCP tunnel**

*Symptom.* Members use an internal MCP server from Claude, but calls fail or never show up at your proxy, the component that decrypts tunnel traffic and forwards it to your servers.

*Check the certificates.* Anthropic sends requests over a TLS session that ends at your proxy. It checks the proxy's server certificate against the certificate authority (CA) certificates registered for the tunnel, and it counts only those that are neither revoked nor expired. With no CA certificate on the tunnel, Anthropic doesn't connect at all.

*Consider loss in transit.* Encryption prevents a system that only forwards or logs this hop from reading the requests or the credentials inside them. It doesn't guarantee delivery: a system between Anthropic and your proxy can drop traffic.

*Rule out cross-customer delivery.* Because of the TLS session, a routing fault can't hand your request to a proxy that belongs to another customer.

*Consider diversion.* The connect token authenticates your tunnel client's outbound connection. A person who holds that token and nothing else can pull requests over to a tunnel client of their own. They can't read those requests, but the requests can fail. If one kind of token could be exposed, follow the leak response. If both the connect token and the setup token, a private key, or an Owner's account could be exposed, follow the compromise response instead.

*The reverse symptom.* Your proxy may also receive requests that Anthropic never sent. Anthropic's restriction on tunnel access blocks callers on the internet, yet an intermediate system can still send its own requests to the proxy. The TLS session offers no proof of origin, so every MCP server has to authenticate whoever calls it.